**Q: Designing database tables for Claude Tag data. How do workspace records differ from channel records?**

The fields match. In the Claude Tag API (a beta for Claude Enterprise organizations only), both objects hold their IDs, their settings with the sources of those settings, and when they were set up and last changed. The JSON differs in these values:

| | Channel | Workspace |
| --- | --- | --- |
| `type` | `slack_channel` | `slack_workspace` |
| Contents of `slack` | `workspace_id`, `channel_id` | `workspace_id` only |
| Schema | `beta_claude_tag_slack_channel` | `beta_claude_tag_slack_workspace` |

The values inside `slack` are Slack's own IDs. If both kinds share one table, use `type` to tell rows apart and let the Slack channel ID column be empty for workspaces.